**Code review: the calculator tool definition in the Claude Cookbook "Tool evaluation" notebook**

The Python notebook (published September 10, 2025, with the model set to `claude-sonnet-4-6`) passes this definition to the agent. Its own comments call both description strings unhelpful.

```python
calculator_tool = {
    "name": "calculator",
    "description": "",
    "input_schema": {
        "type": "object",
        "properties": {
            "expression": {
                "type": "string",
                "description": "",
            }
        },
        "required": ["expression"],
    },
}
```

These notes draw on the feedback that the agent wrote in the sample report.

**`name`: keep.** The agent judged "calculator" clear and descriptive.

**Tool `description`: fill in.** The agent objected that none was provided. It asked for documentation of the supported operations and functions, along with examples of valid expressions.

**`expression` description: fill in.** Nothing told the agent which syntax to use. On the compound interest task it wrote `^` for exponentiation, received an error, and succeeded after changing to Python's `**` in `10000 * (1 + 0.05/12)**(12*3)`. Its request was that the parameter state that it takes Python syntax.

**Function coverage: extend.** The implementation runs `eval(expression, {"__builtins__": {}}, {})`, and it lacks `round()`, `int()`, `floor()`, `cos()`, `sin()`, `sqrt()` and the `math` module. The agent suggested adding common trigonometric, rounding and square root functions, or supporting a library like Python's `math` module. This use of `eval` is for demonstration only; production code should use a safer alternative such as a math expression parser.

**Errors: make them actionable.** The messages pointed out syntax problems without saying how to fix them. The agent wanted an error to propose an alternative whenever a function is unavailable.